**Host-specific proxy resolution in Claude Desktop on 3P**

For some traffic, Claude Desktop on 3P works out the proxy for the particular host it is about to reach, taking the answer from a pinned key (`egressProxyUrl` or `egressProxyPacUrl`) or, without one, from the operating system's proxy settings. That answer is the app proxy for that host. Two kinds of traffic handled this way are the app's `aws` CLI calls during Bedrock sign-in and the sync of configured plugin marketplaces.